A service account key file can supply the credentials for calling Claude on Google Vertex AI from JavaScript or TypeScript. The file path goes into a `GoogleAuth` object from `google-auth-library` as `keyFile`, next to `scopes`:

```js
const client = new AnthropicVertex({
  googleAuth: new GoogleAuth({
    scopes: 'https://www.googleapis.com/auth/cloud-platform',
    keyFile: '/path/to/service-account.json',
  }),
  region: 'global',
  projectId: 'my-project-id',
});
```

The constructor option that receives this object is `googleAuth`, which `@anthropic-ai/vertex-sdk` provides on its `AnthropicVertex` client for customized authentication.